# Launch checklist: can your Claude traffic earn a fallback credit token?

Fallback credit is a Claude Platform beta (header value `fallback-credit-2026-07-01`). A refusal may include a token in `stop_details.fallback_credit_token`, a retry on a fallback model redeems it, and `usage.fallback_credit` reports the result. Work through these items before relying on it.

**Model**
- [ ] The model is one of claude-fable-5-2, claude-fable-5-1, claude-fable-5, claude-mythos-5-2, claude-mythos-5-1, claude-opus-5-6, claude-opus-5-5, claude-opus-5, claude-sonnet-5-6 or claude-sonnet-5-5.

**Betas**
- [ ] The first request sends one of `fallback-credit-2026-07-01`, `fallback-credit-2026-06-01`, `server-side-fallback-2026-07-01` or `server-side-fallback-2026-06-01`.
- [ ] The retry also sends one of them. It need not be the same one.
- [ ] Traffic to Amazon Bedrock or Claude Models on Google Cloud (Google managed) avoids `server-side-fallback-2026-07-01`, which returns a 400 error there.

**Request**
- [ ] It isn't part of a batch.
- [ ] It doesn't turn on `resumption`. If it does, resume on another model instead.

**Conditions known only after the refusal**
- [ ] The request read tokens from the cache, or it produced output that another model can continue.
- [ ] The refusal meets any extra conditions for its category.
- [ ] The refusal didn't come after a tool call that failed to match your schema.

Every token condition has to hold. When one fails, the relevant part of the response looks like this, so the code needs a branch for it:

```json
{
  "stop_details": {
    "fallback_credit_token": null,
    "fallback_has_prefill_claim": null
  }
}
```